**How do I get rid of a skill I don't use anymore in the Claude app?**

Start from your skills list. In claude.ai that's claude.ai/customize/skills/yours. In the Claude desktop app, select **Customize** in the sidebar and then **Skills**, or **Plugins** if your sidebar shows that instead. Open the skill, open the menu at the top of its page, choose **Remove** or **Delete** (whichever appears), and confirm in the dialog.

You can't remove a skill that belongs to an installed plugin, or one that your organization requires or manages. Check where the skill came from first: removing one you created or uploaded deletes it, including for anyone you shared it with.